**Anatomy of a `bedrock-runtime` URL for Claude**

`https://bedrock-runtime.us-west-2.amazonaws.com/model/global.anthropic.claude-opus-5-6/invoke` is the address of a raw HTTP call to Claude Opus 5.6 on Amazon Bedrock. The host contains the region, `us-west-2`. The path contains the inference profile ID, made of the prefix `global`, a period and the base model ID `anthropic.claude-opus-5-6`. The request carries the header `content-type: application/json` and this body:

```json
{
  "anthropic_version": "bedrock-2023-05-31",
  "max_tokens": 1024,
  "messages": [{"role": "user", "content": "Hello, world"}]
}
```

Claude Opus 5.6 is a Covered Model, so meet its data retention requirement before sending.